**The MCP tunnels setup component on Claude Platform**

MCP tunnels, a research preview feature of Claude Platform, include a helper called the setup component, which prepares the certificates and token that a tunnel needs. It has no image of its own. It is a binary named `setup` packaged inside the `mcp-proxy` image. How it gets invoked depends on the deployment: Docker Compose users call it by hand with `docker compose run --rm setup <subcommand>`, while Helm users can leave it to the chart's hooks and CronJobs.

The first subcommand, `setup init`, does the initial provisioning. Given a tunnel ID, it attaches to that existing tunnel; given none, it creates a tunnel. It then generates a certificate authority (CA) and a server certificate, registers the CA, retrieves the tunnel token, and writes everything to the output destination. It needs to know where the Claude API lives, so the base URL is required, through either `--api-url` or the `API_URL` environment variable.

The second subcommand, `setup renew-cert`, has a narrower job. It issues a fresh server certificate and signs it with the CA that is already stored. No API call is made along the way. It accepts three flags: `--output`, `--cert-duration` and `--renew-before`.

Both subcommands share `--cert-duration`, which controls how long the server certificate stays valid. Left unset, it is `2160h`, or 90 days. The two commands therefore split the work by stage: `setup init` establishes the CA, the first server certificate and the token, and `setup renew-cert` replaces the server certificate later using the CA it finds in the output.